**Troubleshooting Token Weather readings in Claude Code**

Token Weather, a mod in the anthropics/claude-code-playground repository, draws a one-line forecast of context use above the Claude Code prompt. Several readings that look like faults are documented behavior.

**Symptom: the band says 0% in a fresh session.**
The mod's token figure is the input tokens that the last response was answered over. Until the first response arrives, nothing has reported usage, so 0% is expected.

**Symptom: Claude Code's "context used" notice shows a higher number than the band.**
The two figures use different denominators. Token Weather divides tokens by the whole context window of the session's model. Claude Code's notice counts against the auto-compact point, which sits lower. During the mod's testing, the notice read 90% while the band read 81%.

**Symptom: the chart of recent turns has lost its earlier bars.**
Token Weather's history of readings is cleared in two situations: when a session starts, and when the plugin reloads. After either event, earlier turns are no longer part of the chart, which otherwise covers the last 12 turns.

**Symptom: another plugin also wants to draw above the prompt.**
Token Weather renders into the `AbovePrompt` component, and the mod's README notes that each session has a single band there. A second plugin that draws `AbovePrompt` competes with Token Weather for that same band. Checking which loaded plugins target `AbovePrompt` is the place to start.